**Checking user profiles from a terminal**

With an API key stored in `ANTHROPIC_API_KEY`, a single shell command fetches an organization's user profiles from the Claude API. The key goes after `Bearer` in an `Authorization` header, and `2026-10-21` goes in the `anthropic-version` header. The target is the `/v1/user_profiles` path on `api.anthropic.com`, which is the List User Profiles endpoint.

```bash
curl https://api.anthropic.com/v1/user_profiles \
    -H 'anthropic-version: 2026-10-21' \
    -H "Authorization: Bearer $ANTHROPIC_API_KEY"
```